**Will the alts brief tell me which private fund to swap out before my client review?**

No. The alts-brief skill in Anthropic's Claude for Financial Advisors plugin makes no fund recommendations. Its job is to report what a client holds on the alternative-investments platforms (iCapital, Addepar and CAIS) and to flag what needs attention, such as cash needed for capital calls or concentration. It does not suggest adding, dropping, or replacing a fund or manager. If a position is flagged, the decision about what to do with it stays with the advisor, who exercises the judgment and makes the recommendation.